Fatima, a QA engineer, reads in Claude's reply that auto mode couldn't check a call. Earlier, Claude Code had denied it with `a hook changed this call's input after auto mode reviewed it`, meaning a hook or mod altered input after the server's review. She needs the test run to proceed.

She has two routes:

- **Stop the change.** Turn off the hook or mod that changed this call or an earlier call in the same Claude response, or ask an administrator to turn it off.
- **Approve the call herself.** Switch to Manual mode.

To find the culprit, she runs these at the Claude Code prompt:

```text
/hooks
/plugin
```

`/hooks` helps her look for a hook, and `/plugin` shows the active mods in a terminal session. After either route, she asks Claude to try the call again.